**We archive every finished session on self-hosted Claude Managed Agents, yet the database keeps growing. What are we missing?**

Archiving doesn't lead to removal. The server never deletes a session because of its age, archived or not, so each session and its history stay in your database until you delete them.

To remove them, delete the session through the API, which takes both the session and its history out of the database. Expect two things when you do. The server keeps the session's ID after the delete, and it can refuse the delete while the session is running.